**Q: I just added code-based grading and ran my eval for the first time. I got a number back, but is it a good score or a bad one?**

On its own, it's neither. The Claude Academy course "Claude with Google Cloud's Vertex AI" treats the first run after implementing code-based grading (checking the format and syntax of generated code with code) as a baseline score, which isn't inherently good or bad. What matters is whether you can improve it by refining your prompts. Change the prompt, run the evaluation again, and compare the new score with the baseline. That comparison gives you a quantitative way to measure prompt engineering progress instead of relying on subjective assessment.